**Q: I'm new to this. Can I just install the sandbox runtime and start Claude Code in it, or is there config to write first?**

Write the configuration first. Out of the box, the sandbox runtime (`@anthropic-ai/sandbox-runtime`, a beta research preview) denies network access and allows writes only to a small set of built-in runtime paths. You have to grant the directories and domains a Claude Code session needs before you launch through it. There are two places for those settings: `~/.srt-settings.json`, or another file that you point to with the `--settings` option. The package README at https://github.com/anthropics/sandbox-runtime documents the schema, and the format may change while the package evolves.